**Q: I've coded for years, and my worry with automated tools is that they read a lab value and jump to a complication the physician never wrote down. What does Anthropic's ICD-10-CM Coding Skill do there?**

The ICD-10-CM Coding Skill in the Claude for Healthcare plugin follows a rule it calls documented specificity: it codes exactly what the clinician documented. Under that rule it never infers complications from labs or imaging alone, so a lab value or imaging finding by itself is not grounds for coding a complication.

The same rule sets the level of detail. When the note doesn't subtype the condition, the skill uses an unspecified code. When the note does give the subtype, the skill uses the specific code. Certified coder review is still expected.